**Worked example: adding a sneaker to a creator selfie without re-painting the room**

A user gives the QuickDesign skill (quickdesign plugin, anthropics/claude-plugins-community) a creator selfie as `@Image1` and a product photo of a sneaker as `@Image2`. The video segment takes place in the same room as the selfie, so the skill's setting-lock principle applies: the prompt should not re-list scene tokens, which are words describing the surroundings.

The skill marks this prompt as wrong:

```
Compose a single photo-realistic vertical 9:16 UGC creator selfie video frame.
@Image1 is the woman — keep her face... Scene: a casual cozy bedroom or small
living room, soft natural daylight from a window to one side, neutral cream-
colored wall behind her with shallow depth of field, part of a houseplant or
framed art glimpsed at the edge of the frame...
```

According to the skill, `nano-banana-2` treats cream walls, a plant or soft natural daylight as a fresh scene description and re-paints them even though the selfie already shows them. Drift accumulates as a result.

This prompt is the one the skill marks as right:

```
Edit @Image1 to add a beige low-top sneaker matching @Image2 EXACTLY,
held with both hands at chest level. Keep the room, lighting, outfit,
hair, makeup, jewelry, and pose framing unchanged from @Image1.
```

It opens with "Edit @Image1 to add...", one of the skill's default edit-style triggers. The others are "Modify @Image1 by adding...", "Take @Image1 as-is and only change...", "Preserve every pixel of @Image1 except for...", "Keep @Image1 unchanged. Add..." and "Same exact image as @Image1, but with...".

Such wording nudges `nano-banana-2` to alter only the requested region, keeping the selfie's lighting, grain, color cast, slight blur and "phone selfie" quality. The skill's advice is to trust the reference and describe only what is new, because verbose, scene-prescriptive prompts trigger compose mode inadvertently.